quote-build, the quoting skill of the Claude for Manufacturing plugin, has a fallback for the case where closed-work-order cost, the actual cost recorded on finished jobs, is not available. It builds the quote up from standard cost and attaches the label "standard cost (3rd preference, no actual-cost comparable)". The reason it gives for the label is that standard cost does not say whether the last job made money.